`check-follow-up-results` is a skill in MakeBox's Lead Follow-Up for GoHighLevel plugin. It shows which GoHighLevel follow-up messages were delivered, which failed, and who wrote back. The skill is meant for moments when someone asks whether leads replied, whether an SMS was delivered, or how the follow-ups went.